The "Workflow improvement planner" is a Claude Academy use case for Claude.ai, listed under Operations and estimated at about 15 minutes. It is aimed at nonprofits. Claude helps the organization define a workflow challenge, turn the pain points of that process into a structured improvement plan, and design AI-powered solutions that save time and increase capacity.